# Change ticket template: new key policy for an AWS KMS key used with Claude CMEK

**Scope.** Use this ticket when replacing the key policy of an AWS KMS key that serves as a customer-managed encryption key (CMEK) for Claude and already protects data.

**Before the change.** Attach the current policy to the ticket. This AWS CLI command prints it:

```bash
aws kms get-key-policy \
  --region <REGION> \
  --key-id <KEY_ARN> \
  --policy-name default
```

**Required statement.** The new policy must include the statement below, so that Anthropic can still decrypt the data the key already protects.

```json
{
  "Sid": "AllowAnthropicCMEKDecryptExistingData",
  "Effect": "Allow",
  "Principal": {
    "AWS": "arn:aws:iam::915198916910:role/anthropic-cmek-client-us"
  },
  "Action": "kms:Decrypt",
  "Resource": "*",
  "Condition": {
    "StringEquals": {
      "kms:EncryptionContext:anthropic:compartment_uuid": ["<COMPARTMENT_UUID>"]
    }
  }
}
```

Replace the placeholder with the compartment ID of every workspace the key is attached to now, plus every workspace it was attached to before.

**Approver's checks.** Each item below is a known cause of failed CMEK verification on AWS KMS.

- Anthropic's role receives its access in the key policy. Access granted through IAM instead does not pass.
- The `org_uuid` condition holds the Anthropic organization ID, written as the UUID alone with the `org_` prefix left off.
- A `compartment_uuid` condition names the compartment ID of each workspace the key is attached to.

**After the change.** Run the same `get-key-policy` command and confirm that the printed policy contains the decrypt statement with the full set of compartment IDs.